Placing the target company on its own row beneath one row per peer puts its multiples next to theirs. Every row carries company name, ticker, market cap ($B), enterprise value (EV) to revenue and EV to EBITDA on both trailing and forward bases, forward P/E, revenue growth and EBITDA margin. The template closes with this note:

```
Note: Market data as of [Date]. LTM = Last Twelve Months. NTM = Next Twelve Months.
Source: FactSet, company filings, [Analyst] estimates.
```

Anthropic's initiating-coverage skill (financial-services repository) labels this layout MANDATORY FORMAT in its Task 3 valuation workflow.